Comparing travel experiences without jumping between pages or tabs is the aim behind one app's result format in Claude. To make that possible, every result concentrates on practical details about the tour, attraction or experience. This claim comes from the Claude marketplace listing for the Viator app, which lets users search Viator's catalog and book things to do.